**Planning retrospective: three corrections to a Claude Mythos 5 batch job**

A verified security team planned an overnight job in which Claude Mythos 5 would read product manuals and write long threat assessments. Review caught three errors before launch.

**The output estimate assumed the wrong limit.** The draft called for 250k-token reports through the Message Batches API with the `output-300k-2026-03-24` beta header. That header raises batch output to as much as 300k tokens for Claude Opus 5.5, Opus 5, Sonnet 5.5, Sonnet 5, Haiku 5.5, Opus 4.8, Opus 4.7, Opus 4.6 and Sonnet 4.6. Claude Mythos 5 is absent from that list. Its stated maximum output is 128K tokens, the synchronous Messages API limit, so the team capped each report at 100k tokens.

**The input estimate used an old ratio.** The largest manual set ran to 450k words. At about 750k words per 1M tokens, the ratio for models before Claude Opus 4.7, that is roughly 600k tokens. The current tokenizer, introduced with Opus 4.7, fits about 555k words (or 2.5M Unicode characters) in 1M tokens, which gives roughly 810k. The set still fits the 1M-token context window of Claude Mythos 5, with less room to spare. Scanned figures could be sent as they were, since the model takes text and images as input and produces text.

**The budget omitted the batch discount.** The revised job totals 8M input tokens and 2M output tokens. At the Claude Mythos 5 base prices of $10 and $50 per million tokens, that is $80 plus $100, or $180. The Batch API takes 50% off input and output alike, which brings the job to $90. The plan used no prompt caching, which has separate rates per million tokens: $12.50 for a 5-minute write, $20 for a 1-hour write and $1 for a read.